**Q: Moving the Agent SDK's example Redis session store from a single node to Redis Cluster. Anything to change in the keys?**

Yes. In the Claude Agent SDK for TypeScript, the reference Redis `SessionStore` adapter can store one session's transcript data under more than one key, and those keys share the `{projectKey}:{sessionId}` prefix (the braces here mark placeholders for the project key and session ID). On Redis Cluster, all keys with the same such prefix should hash to the same slot.

To get that, wrap the shared part in `{...}` hash tags, using literal braces in the key. This step applies only if you use Cluster. Since the adapter is reference code that you copy into your project, make the change in your copy.